Anthropic Sandbox Runtime (srt) does not follow a symlink whose target cannot be looked at while it expands a `denyRead` pattern on Linux, for example when a directory above the target is not searchable. If the pattern would continue through the link rather than match it, nothing is denied for it and what lies behind it is not masked. If the link is itself a match, it is still denied, under its own spelling.